The **Managed settings (remote)** row of `/status` in Claude Code names which of `hooks` and `statusLine` Claude Code took from the organization's Enterprise Admin Console JSON. It does so after the developer starts Claude Code again. Seeing `hooks` in the row doesn't prove that they loaded: the row names `hooks` even when Claude Code couldn't read them, and the settings error shown at the start reports that case. Both settings need Claude Code 2.1.336 or later.